Luis copied Anthropic's example workflow for running Claude on his web agency's repository through a cloud account. It refers to an app ID and a private key that he never created, and he would rather not register an app of his own.

The Claude Code GitHub Actions example workflows for Amazon Bedrock, Google Cloud's Agent Platform and Microsoft Foundry all authenticate to GitHub with a custom GitHub App. Two other identities work after a small edit.

With the official Claude GitHub App installed on the repository, Luis deletes the "Generate GitHub App token" step and the `github_token` line.

With GitHub's automatic token, he deletes the same token-generation step but keeps the line and changes it:

```yaml
github_token: ${{ secrets.GITHUB_TOKEN }}
```

The automatic token needs no app at all, but GitHub doesn't trigger CI workflows on commits made with it.